# Five Commands of the ai-governance-legal Plugin, Compared

The ai-governance-legal plugin, in Anthropic's `anthropics/claude-for-legal` repository, supports in-house AI governance counsel. Its setup skill, cold-start-interview, writes a practice profile, a file recording the team's positions, and then has Claude ask, "Want to see what I can help with?" A yes brings up a specific list of five capabilities. Claude is told to skip the offer when the user already named a concrete first task during the interview. The skill's reasoning is that one offer fixes two problems: the cold-start problem, where the user doesn't know what to do first, and the value-prop problem, where the user doesn't know what the plugin can do.

| Command | What it examines | What it does |
|---|---|---|
| `/ai-governance-legal:vendor-ai-review` | Vendor AI terms, such as AI provisions in a SaaS agreement | Checks them against the team's training-on-data, liability and model-change positions |
| `/ai-governance-legal:use-case-triage` | A proposed AI use case | Runs it against the use case registry and sorts it as approved, conditional or not approved |
| `/ai-governance-legal:aia-generation` | For example, a high-risk use case | Produces a structured AI impact assessment (AIA) with regulatory classification and recommended conditions |
| `/ai-governance-legal:reg-gap-analysis` | A new AI regulation | Diffs it against the team's posture, showing the gaps it opens and the remediation it forces |
| `/ai-governance-legal:policy-monitor` | Saved AIAs, triage results and vendor reviews | Finds where the written AI policy no longer matches practice and proposes updates |

Four of the commands start from a single item, while `policy-monitor` looks across work already saved. For a first run, the skill recommends triaging one real use case from the backlog, calling it "the fastest way to feel what the registry gives you."